**Doesn't the housing intake template in Claude for Law School Clinics stick to lease and rent questions?**

No, it reaches further than that. The `housing.md` template, which the `/client-intake` skill uses for housing matters, covers five topics: housing type, what happened, lease and payment, habitability, and timeline. Lease and payment questions make up just one of the five. The file is one of the practice-area intake templates in the legal-clinic plugin of Anthropic's claude-for-legal repository, and each of those templates sets out the questions to ask a client and the order in which to ask them.